Most fetches on the Claude API are better left cacheable, because going around the web fetch tool's cache makes each retrieval slower. Two cases justify the extra delay: an explicit request from the user for fresh content, and a fast-changing source such as a live scoreboard. The setting behind this trade-off is `use_cache`, available from `web_fetch_20260309` onward. Left unset, it is `true` and cached content may be returned.